With an agent ID in `$AGENT_ID` and an environment ID in `$ENV_ID`, one shell line can launch a Claude Managed Agents session and store nothing except its identifier:

```sh
SID=$(ant beta:sessions create --agent "$AGENT_ID" --environment-id "$ENV_ID" --title "Task" --transform id -r)
```

The agent flag is `--agent`, while the environment flag carries a suffix, `--environment-id`. Here the session is titled "Task". Trimming the response to its `id` field is the work of `--transform id -r`, and the subcommand that starts the session is `beta:sessions create` in `ant`, Anthropic's CLI for the Claude API.